"Let's wrap it in a loop until it passes," suggests a developer at an online chess academy, after a server error ended the creation of a new Claude Platform workspace. The loop would undo a deliberate safeguard.

The Anthropic Terraform provider (`anthropics/anthropic`) doesn't retry most creates after a server error or a dropped connection, and the reason is to avoid duplicates. An error of either kind leaves the outcome unknown: the workspace might exist on Claude Platform while Terraform state, the record of what Terraform manages, has no entry for it.

The developer should check whether the workspace exists. If it does, the next step is to import it with an `import` block and its import ID, which the resource's Terraform Registry reference page shows. Without the import, the following apply can create a duplicate or fail.